Ingrid is designing a search site for Model Context Protocol (MCP) servers, plus a companion client that connects to whichever result a user picks. She needs data that she can store and index in bulk, and she also needs fresh details at connection time. She assumed one mechanism would serve both.

SEP-2127, the proposal created on 2026-01-21, describes two. MCP Server Cards provide out-of-band, HTTP-oriented discovery: public, cacheable and indexable metadata that can tell a client where to connect. The `server/discover` RPC provides live, in-protocol discovery, works consistently across transports, and applies once an endpoint is known and reachable.

For the search index, Ingrid should collect and cache Server Cards, since they require no connection to the servers. In the companion client, she should take the endpoint from the card and then call `server/discover` for live values.